Admin API credentials are mandatory for the legacy Usage and Cost API, because its endpoints are part of the Claude Platform Admin API. Three kinds are accepted: a Console Admin API key (`sk-ant-admin01-...`), an access token with the `org:admin` scope, and a personal or service account key scoped to the organization. Any key scoped to a single workspace, workspace keys included, doesn't work. This cURL request authenticates with an Admin API key:

```bash
curl "https://api.anthropic.com/v1/organizations/usage_report/messages?\
starting_at=2025-01-08T00:00:00Z&\
ending_at=2025-01-15T00:00:00Z&\
bucket_width=1d" \
  -H "anthropic-version: 2026-10-21" \
  -H "x-api-key: $ANTHROPIC_ADMIN_KEY"
```